"Building Effective Human Agent Teams (Beta)" sets out several learning outcomes, and one of them concerns the nature of work itself. After finishing this Claude Academy course, a learner should be able to explain how work changes when a team goes from single-player AI to multiplayer AI. The first term refers to asking AI for help with tasks as a trusty assistant, while the second looks more like building a human-agent team.